Six Markdown headings are enough to lay out a project's context for Claude Code in the example Anthropic gives: Project Context, About This Project, Key Directories, Standards, Common Commands and Notes. The project they describe is an invented API service, used only for illustration. This layout appears as the sample CLAUDE.md file in "Using CLAUDE.md files: Customizing Claude Code for your codebase", dated November 25, 2025.